**In a Claude Tag API channel response I see `"type": "default"` under `sources`. That's our org's defaults from claude.ai, right?**

No, your organization's Slack defaults appear as `slack_default`. The type `default` marks the built-in value, which applies because no level sets that setting. When you read a channel with `include_inherited` set to `true` in the Claude Tag API (beta, Claude Enterprise only), `sources` distinguishes these origins:

- `slack_channel`, with a `slack_channel_id`: the channel's own value.
- `slack_workspace`, with a `slack_workspace_id`: inherited from the workspace.
- `slack_default`: inherited from your Slack defaults.
- `default`: the built-in value.

This entry shows that a workspace set `enabled`:

```json
"enabled": {
  "type": "slack_workspace",
  "slack_workspace_id": "slws_011CZkZnWa7xPc3uJfZe5LgT"
}
```